"Here is the most relevant sentence in the context:" is the sentence Anthropic added to the start of Claude's response when it ran the needle-in-a-haystack evaluation internally, a test of recalling one sentence embedded in a long document. This single addition raised Claude 2.1's score from 27% to 98%. Anthropic reported in December 2023 that the result was near complete fidelity throughout the model's 200K context window.